`updateViaUpdatesHost` is a boolean key in the managed configuration of Claude Desktop on third-party (3P) deployments, labeled "Check for updates on releases.claude.com" in the app. It defaults to `false` and has existed since version 1.26832.0. Turning it on makes the app read its update feed from `releases.claude.com`, which lets a network keep `api.anthropic.com` blocked. The key moves the feed only. Claude Desktop still fetches the installer itself from `downloads.claude.ai`, so that host has to remain reachable.